A bus operator's agent rebuilds route schedules unattended with Claude Fable 5.1. Management wants no interruptions except one: a confirmation before any timetable goes public. The developer considers rewriting the first lines of the autonomy block, the system prompt addition that discourages early stops, to fit that rule.

Those lines should remain untouched:

```text
You are operating autonomously. The user is not watching in real time and cannot answer questions mid-task, so asking 'Want me to…?' or 'Shall I…?' will block the work.
```

Telling the model that nobody is watching carries much of the block's effect. Required confirmations go in an added sentence after the opening, here one naming timetable publication.

One side effect needs testing. The block can make Claude Fable 5.1 less likely to ask about ambiguous requests, so the developer should try loosely worded scheduling tasks from the operator's own workload and judge the trade-off.